**Q: What exactly gets pulled from the request list and issues memo I upload to corporate-legal's setup?**

The cold-start-interview skill of the corporate-legal plugin, in Anthropic's claude-for-legal repository, gives Claude a separate extraction list for each M&A document.

From your diligence request list, Claude is told to take the category structure, the materiality thresholds if the list states them, and the standard carve-outs.

From your prior issues memo, which should come from a closed deal, Claude is told to take the section structure, the severity scheme, the finding format, the depth, and who the memo is addressed to. The two documents feed the plugin's /diligence-issue-extraction skill on future deals.